The comps-analysis skill in the market-researcher plugin of Anthropic's financial-services GitHub repository ties metric choice to the question a comparable company analysis answers. Under its decision framework, "Which company is growing fastest?" calls for Revenue Growth %, EBITDA CAGR (compound annual growth rate) and User/Customer Growth, skipping margin metrics and leverage ratios. "Which is the best cash generator?" calls for FCF (free cash flow), FCF Margin, FCF Conversion and CapEx (capital expenditure) intensity, skipping EBITDA and P/E ratios.